**MCP votes normally run seven days, and the review window is closed by the last month. How does an urgent spec fix ever get approved in time?**

Emergency votes have looser timing but the same approval bar. Under SEP-3398, the Model Context Protocol (MCP) process proposal accepted on 2026-10-14, emergency votes during hard freeze, which begins 1 month before release, may take place and conclude outside the Core Maintainer review window. The primary release manager may also shorten the seven-day voting period when needed, notifying all eligible Core Maintainers of the deadline and the reason. However short the period, approval still requires affirmative votes from more than half of all eligible Core Maintainers.